A procurement officer at a hotel in Georgia has received an offer from a supplier she has never dealt with, and the price is quoted in a foreign currency. Before replying, she wants to look the company up in the official records and see the official exchange rate.

Both checks are part of Waybill.ge, a plugin in the Claude marketplace that connects Claude to financial systems in Georgia. According to its listing, users can check companies in the public registry (NAPR) and check official NBG exchange rates, in plain language. She could first ask Claude to check the supplier in NAPR, and then ask for the official NBG exchange rate for the currency on the offer. The same plugin also issues and tracks RS.GE e-waybills and e-invoices and answers read-only questions about accounting and bank accounts.